Seven days is the voting period for a critical fix to the Model Context Protocol (MCP) specification after hard freeze (1 month before release), but it can be cut short on one condition: every eligible Core Maintainer has to be told the new deadline and why it was set. The vote is recorded, is put to all eligible Core Maintainers, and does not have to fall within the Core Maintainer review window. Opening it, shortening it, and sending that notice all belong to the primary release manager.